A logistics company wraps its Claude client in a small factory function that accepts custom network settings, and the function's type hints borrow names from the `anthropic` package. Once the Python SDK is upgraded from 0.x to 1.x, those names stop resolving.

The HTTP layer of 1.x moved from `httpx` to its maintained fork `httpx2`, and the SDK's own names for transports and proxies were removed. The replacements come from `httpx2`:

| Removed | Replacement |
|---|---|
| `anthropic.Transport` | `httpx2.BaseTransport` |
| `anthropic.ProxiesTypes` | `httpx2.Proxy` |
| `anthropic._types.AsyncTransport` | `httpx2.AsyncBaseTransport` |

`anthropic._types.ProxiesDict` was removed along with them, leaving `httpx2.Proxy` as the proxy type. The fix is to replace the imports and each reference. A synchronous factory annotates its transport as `httpx2.BaseTransport`, and an asynchronous one uses `httpx2.AsyncBaseTransport`.